Before letting her team use an AI tool for letters to counterparties, a general counsel at a construction firm asks what it checks before it writes a single sentence.

In the claude-for-legal litigation-legal plugin, the demand-draft skill answers with a pre-draft gate, a checklist that comes ahead of drafting. It has seven items:

1. privilege filter
2. admission risk
3. accord-and-satisfaction
4. FRE 408 posture (FRE 408 is the federal settlement-communication rule)
5. waiver scan
6. tone
7. factual accuracy

The workflow's instruction to Claude about this gate is direct: "Do not proceed until each is engaged." Template selection and the in-chat draft come only after that step, so the general counsel's lawyers would work through all seven points before seeing any letter text.